A freelancer finishing a wedding-seating planner owes her client a handover note. The app uses Claude on Amazon Bedrock, and the client, who will pay the running costs, asked where to read about prices. Her draft said only "search online", which she knew would not do.

Three references cover pricing for Claude on Amazon Bedrock, and the note can list them by publisher.

AWS provides two of them:

- The Amazon Bedrock pricing page is at https://aws.amazon.com/bedrock/pricing/.
- The Bedrock pricing guide, AWS's pricing documentation, is at https://docs.aws.amazon.com/bedrock/latest/userguide/bedrock-pricing.html.

Anthropic provides the third:

- "Cloud platform pricing" is in the Claude Platform documentation.

Grouping them this way tells the client who wrote each one: the cloud provider for the first pair, and the model's maker for the last. She replaces her placeholder sentence with the three entries.